The Security page is where Admins manage organization discovery, the Claude Console feature that lets people with a business email address find and join an organization at sign-up. To enable discoverability:

1. Log in as an Admin.
2. Open the Security page, which lists the organization's domains at the top.
3. Click the toggle under Discoverable for the domain people should search for.
4. Under User provisioning, find New member approval and choose "Approve automatically" or "Require admin approval."

Organizations with single sign-on (SSO) enabled must turn SSO off before enabling the feature.